**Reusing a single-place credential elsewhere in Slack**

A credential set up from one channel's page in Claude Tag works in that channel and nowhere else, while one set up from a workspace's page covers all of that workspace's channels. When another team later needs the same credential, the admin opens the connector's page and selects the credential in the new place's row, using **Add place** if that location isn't shown. Those rows live under **Assign access**.